Adding transcript logging to an eval by making a second request per prompt looks like a simple fix, but it breaks the link between evidence and grade. The second request produces a new sample from Claude, and the score still belongs to the first. The fix is to save the transcript from the very call whose output gets graded. `/claude-api hillclimb` requires this: transcript and score for a case come from the same model call.